A screenshot shared in an esports league's public chat shows the full credential that links its match-scheduling assistant to internal servers. The developer on call has a checklist from the last scheduled swap and wonders whether to run it again.

That checklist is the wrong tool here. The credential is the connect token of a Claude Enterprise MCP tunnel, the value that the tunnel client reads when it starts. Routine replacement creates a new token, deliberately keeps the old one active while each install is switched, and has an Owner revoke the old token only at the end. It is not intended for an exposed token.

When a connect token has leaked, follow the procedure for responding to a leaked credential instead of the replacement steps. The same rule applies if the league's tunnel is a research preview tunnel.